When refusal fallbacks run through a handler on the client, as the Anthropic C# SDK does with `BetaRefusalFallbackHandler`, state is tracked per conversation. The application creates a state object for the conversation and wraps that conversation's API calls in a `using` block:

```csharp
var fallbackState = BetaFallbackState.Create();
using (fallbackState.Use())
{
    // send this conversation's requests here
}
```

The factory method is `BetaFallbackState.Create()`, and `fallbackState.Use()` opens the scope. The handler is meant for platforms besides the Claude API and Claude Models on Google Cloud (Anthropic managed).